**Catching every event after a user message: Claude Managed Agents in Ruby**

A Ruby program that sends a message to a Managed Agents session and only then starts listening can miss the earliest events, since the SSE stream carries nothing from before it was opened. Reverse the order: connect, send, then iterate. In the Ruby SDK's beta namespace, the connecting call is `stream_events` and the sending call is `send_`, spelled with an underscore at the end.

```ruby
stream = client.beta.sessions.events.stream_events(session.id) # step 1

client.beta.sessions.events.send_(                             # step 2
  session.id,
  events: [{
    type: "user.message",
    content: [{type: "text", text: "Review the auth module"}]
  }]
)

stream.each do |event|                                         # step 3
  puts "#{event.type}: #{event.id}"
end
```